**Q: New Owner on a Claude Enterprise plan here. Where do I actually click to stop, or later restart, Anthropic's update emails to our members?**

Both actions start in the same place:

1. Go to "Anthropic support and updates." Some organizations see this section labeled "Anthropic updates."
2. Find "Email updates from Anthropic."

To stop the emails, turn the switch off and then select "Turn off" in the dialog that appears. To restart them, turn the switch on; that direction has nothing to confirm. Either change can take some time to take effect. The setting isn't available for every Enterprise organization, so contact Support if you're an Owner and don't see it.